**In Python, can't I just pass a list of open file handles to upload a plugin's loose files?**

That loses the directories. The Python SDK sends a bare file object under its base name only, and the Plugins API (Claude Enterprise organizations) needs each file's path within the plugin. Pass `(filename, file)` tuples so the paths survive:

```python
client = anthropic.Anthropic()

with (
    open(".claude-plugin/plugin.json", "rb") as manifest,
    open("skills/account-research/SKILL.md", "rb") as skill_md,
):
    plugin = client.organization.plugins.create(
        files=[
            (".claude-plugin/plugin.json", manifest),
            ("skills/account-research/SKILL.md", skill_md),
        ],
        marketplace_id="marketplace_01Lp8uM5qS1yG6tV3aW4kQ7r",
    )
```

The first item in each tuple is the path the file gets inside the plugin. The `marketplace_id` argument is optional and here targets a named `manual` marketplace owned by the organization.